## `stream.get_final_message()` inside a runner loop

`stream.get_final_message()` returns the accumulated message for one turn. In the Claude API's Python SDK, a beta tool runner created with `stream=True` yields a new stream on every pass through `for ... in runner`, and each stream covers a single turn. The application reads that stream event by event, then calls the method on the same object.

```python
runner = client.beta.messages.tool_runner(..., stream=True)
for stream in runner:
    for event in stream:
        print(event.type)
    message = stream.get_final_message()
```

Here `message` is the result of that turn alone, and the next iteration brings another stream.